The treasurer of a small rowing club has to approve spending on an app for race sign-ups. One member has offered to build it with Claude, which he already subscribes to. The treasurer's question is whether the app-building service will also sell them its own credits for the AI work.

For Floot, a plugin in the Claude marketplace that builds and hosts websites and mobile apps, the listing answers directly: "Claude does the building with your existing Claude subscription, so you don't buy any AI credits from Floot." The reason lies in who does the work. Claude writes the code, and it does so under the subscription the member already has. The statement is Floot's own, and it concerns AI credits specifically, so that is the line the treasurer can leave out of the budget.